Filling out a half-written JSON file for a food-truck menu translator on Azure Kubernetes Service (AKS), a developer has the name and the claim matching done. She is unsure which fields remain, and she assumes that the lifetime field should mirror her Microsoft Entra token's lifetime.

An Anthropic federation rule, which maps matching Entra tokens to a service account, also names its issuer, target, workspace, scope and token lifetime:

```json
{
  "name": "menu-translator",
  "issuer_id": "fdis_...",
  "match": {
    "audience": "<APP_ID>",
    "claims": { "oid": "9f8e7d6c-1a2b-3c4d-5e6f-...", "tid": "<TENANT_ID>" }
  },
  "target": { "type": "service_account", "service_account_id": "svac_..." },
  "workspace_id": "wrkspc_...",
  "oauth_scope": "workspace:developer",
  "token_lifetime_seconds": 600
}
```

The `workspace:developer` scope and `600` are Anthropic's example values for Entra Workload Identity. Her assumption about lifetime is mistaken: `token_lifetime_seconds` applies to the Anthropic access token that the exchange returns and has no bearing on the Entra token. The Anthropic SDK refreshes that access token.